Ingrid is a cloud engineer at a game studio in Stockholm. Her third-party deployment of Claude Desktop uses Amazon Bedrock, and she expected fresh sessions to open on a model that AWS offers only with the `global.` prefix. They open on an `eu.` model instead, and she has been telling people to switch by hand.

This ordering came with Claude Desktop v19.39161.7 (2026-12-21). It applied to new Amazon Bedrock sessions with no saved model, where `inferenceModels` (the setting that lists models) is unset and the app gets AWS's model list. Under those conditions, sessions started on a current model with a geographic profile, such as `eu.`, before one with only `global.`. To have sessions start on the `global.` model, Ingrid lists it first in `inferenceModels`.